**Claude Tunnels API: status and required header**

The Tunnels API is the part of the Claude API whose endpoints sit under `/v1/tunnels`. It is in research preview, and Anthropic's API reference warns that it may change without a deprecation period. Every request to it requires the `anthropic-beta` header, which carries beta names, with the value `mcp-tunnels-2026-06-22`. A request to list tunnels looks like this:

```http
GET /v1/tunnels
anthropic-beta: mcp-tunnels-2026-06-22
```